During review of the access rule for a marina's berth-booking assistant, which calls Claude from Azure, one engineer notices that the intended recipient was typed as `api://` followed by an ID. Another asks why the tenant is not checked at all.

The first concern is a real error. In Workload Identity Federation with Microsoft Entra ID, the `aud` claim of a v2.0 managed identity token is the client ID of the app registration that represents the Claude API audience, the bare `<APP_ID>` GUID. The `audience` field of the Anthropic federation rule must always equal the token's `aud` exactly.

The second is optional. The `tid` claim holds the tenant ID, and a rule matches it only for defense in depth. The issuer URL, `https://login.microsoftonline.com/<TENANT_ID>/v2.0`, already pins the tenant. Tokens whose `ver` is `1.0` have different claim names and values.